Nadia owns a small landscaping business and recently learned of a city contract a week after bidding closed. She uses Claude chats often, but she couldn't ask about an opening she had never heard of. Her fix has been a reminder to browse a few websites, which she skips when busy.

In a Claude chat, a person has to know about a problem or opportunity before asking for help. Claude Duet, a proactive agent, differs because it can keep checking connected apps and the web. Nadia can therefore ask for work that starts when something changes over time. She might ask Claude Duet to keep checking for new landscaping contracts and begin a draft when one appears. She sends that request once she has connected her apps and turned on notifications.